Justin Spratt of Quantium, asked by Anthropic about enterprises' worries over AI investments coming out of 2025, described C-level anxiety about pilots that didn't translate into value. In some cases, he said, big deals landed without execution plans or transformation roadmaps. He argued that "AI moves at the speed of culture" and that the rate-limiting factor at scale is change management, not technology. For that reason the Australian AI and data analytics firm rolled Claude across its own organization first, and it centres client work on leadership role-modeling and training.